**I figured the memory tool was a key-value store with get and set. What can Claude really do with it?**

It works with files instead of keys. The Claude API memory tool operates on files in a `/memories` directory, and it supports six commands: `view`, `create`, `str_replace`, `insert`, `delete` and `rename`. Together they let Claude create, read, update and delete files that persist between sessions. For example, Claude might `create` a file of meeting notes under `/memories`, `view` it in a later conversation, and fix an outdated line with `str_replace`.

Because the tool is client-side, your implementation controls the storage and executes each of those commands. Keep secrets such as API keys, passwords and tokens out of the files.